A wedding-photography studio's TypeScript agent moves finished galleries to client folders using a file tool. After one failed move the agent carried on to later steps, and the developer now wants any failure to halt everything.

The agent runs on the TypeScript SDK's tool runner, a beta Claude API helper that passes tool errors back to Claude unless the code steps in. Calling `runner.generateToolResponse()` on `tool_use` turns exposes the results before they are sent. The code confirms that a result exists and that its content isn't a string, then scans the blocks:

```typescript
for await (const message of runner) {
  const toolResultMessage =
    message.stop_reason === "tool_use" ? await runner.generateToolResponse() : null;

  if (toolResultMessage && typeof toolResultMessage.content !== "string") {
    for (const block of toolResultMessage.content) {
      if (block.type === "tool_result" && block.is_error) {
        throw new Error(`Tool failed: ${JSON.stringify(block.content)}`);
      }
    }
  }
}
```

Using `console.error` in place of `throw` lets the loop continue, and Claude deals with the error.